**The runner's binary sets the session version**

A Claude Code self-hosted runner, by default, starts each session's child process from its own binary and turns off auto-update inside the sessions it spawns. Every session therefore runs the version installed on the host or built into the image. Updating Claude Code on the host doesn't change anything immediately; the new version takes effect the next time the runner starts. Self-hosted environments are in public beta on Team and Enterprise plans.